A Linux administrator is listing every file on her team's workstations that stores a login, and she has reached the ones created when users sign in to the servers that their plugins connect to. On Windows and Linux, Claude Desktop on third-party (3P) writes those sign-ins to plugin servers, when they are made outside **Code**, to a file named `.credentials.json`. She should look for it in two locations in the application-data directory, `plugin-mcp-auth/` and `connectors/*/plugin-mcp/`. On Linux the application-data directory is `~/.config/Claude-3p/`, and on Windows it is `%LOCALAPPDATA%\Claude-3p\`. On these two platforms the app doesn't encrypt the user's sign-ins to plugin servers, so their protection at rest depends on the device's full-disk encryption, such as BitLocker.